`stop_reason == "tool_use"` is the only condition under which a Python manual streaming tool loop for the Claude API executes tools. After the loop has dealt with `pause_turn`, `schema_enforcement_failed`, `end_turn`, `refusal` and `max_tokens`, a response may still hold tool blocks alongside some other stop reason. In that case the loop raises an error that reports the early stop.

```python
if response.stop_reason != "tool_use":
    raise RuntimeError(f"stopped early: {response.stop_reason}")
```